# Design note: the reverse proxy in front of an Inference hooks server

**Context.** A Claude Enterprise organization is deploying Inference hooks, which only that plan offers. Its AI security server, the service that returns allow or deny verdicts to Anthropic, runs behind a TLS-terminating reverse proxy on a host the team controls.

**Public address.** The proxy serves `https://` on port 443 from a publicly routable host and presents a certificate that validates against the public CA trust store. An internal address is ruled out, because Anthropic refuses private, loopback, and carrier-grade NAT ranges when connecting. The hostname gets an IPv4 address. IPv6 addresses may exist beside it, but Anthropic uses the IPv4 one, and it refuses a URL whose host is an IPv6 address or `localhost`.

**Path.** The team picked `https://hooks.example.com/claude/verdict`. The path is a free choice, as Anthropic posts to the configured URL as a whole and adds no fixed suffix. The proxy forwards that route internally and never answers it with a redirect, since the URL must be the final destination.

**Headers to pass through.** Three headers are fixed on every request: `Content-Type: application/json`, `User-Agent: anthropic-dlp/1`, and `Accept-Encoding: identity`. Any custom request headers the administrator configured arrive with them. After the organization has a signing secret, requests also include the `webhook-*` signature headers, so the proxy forwards those to the server that verifies them.

**Acceptance check.** An administrator enters the URL as the endpoint and runs **Test connection**. The result shows the verdict the server returned, which confirms a full round trip through the proxy.